**Verifying the body of a downloaded Artifact version**

Checking that an Artifact version arrived intact from the Claude Compliance API is possible with a checksum header in one case: the version is a single file stored uncompressed. A file stored compressed has no such header, and neither does any ZIP archive. A client of `GET /v1/compliance/apps/code/artifacts/{artifact_id}/versions/{version_id}` should look for the value and compare the body with it if it is there. The header is `Content-MD5`, and its value is base64-encoded.